**Post-release grace on a Claude Code self-hosted runner**

The post-release grace is a stage in the deferred shutdown enabled by `--defer-shutdown-max-min <n>` on a Claude Code self-hosted runner (v2.1.238 or later). It begins when the `n` minutes run out and lasts 75 seconds at default settings. If `--drain-wait-sec` is above 60 seconds, it lasts `--drain-wait-sec` plus 15 seconds instead. When the grace ends, the runner drains, meaning gracefully shuts down, whatever sessions remain, and the control plane requeues each drained session to another runner right away. Self-hosted environments are in public beta on Team and Enterprise plans.